After patching Anthropic's computer use demo, a platform engineer wants a throwaway copy running in the background so that he can test it. The `verify` skill in the `computer-use-demo` directory of the claude-quickstarts repository gives the commands, to be run from that directory:

```sh
docker build . -t computer-use-demo:verify
docker rm -f cu-verify 2>/dev/null
docker run -d --name cu-verify \
  -e ANTHROPIC_API_KEY=$ANTHROPIC_API_KEY -e WIDTH=1024 -e HEIGHT=768 \
  -p 18501:8501 -p 18080:8080 -p 16080:6080 computer-use-demo:verify
```

The first line tags the image `computer-use-demo:verify`. The second removes any earlier container named `cu-verify`. The third starts a detached container with that name, passes in the API key from his shell, and sets `WIDTH` to 1024 and `HEIGHT` to 768. Host ports 18501, 18080 and 16080 map to container ports 8501, 8080 and 6080, so the Streamlit app is reached on `localhost:18501`.